# Decision guide: what does Claude Viewer expose?

Before granting `roles/claude.viewer` on Claude Models on Google Cloud (Anthropic managed), check what its Google Cloud IAM permissions reveal. The role holds every `get` and `list` permission on workspace resources, and some `get` permissions cover many routes.

**Should the person see session contents?** Viewer includes `sessions.get`, which opens a session's record, its resources, and its event history and live stream through `GET /v1/sessions/{session_id}/events` and `GET /v1/sessions/{session_id}/events/stream`. It also opens the session's threads, along with each thread's events and stream. Granting Viewer therefore lets the holder read the complete event history of every session. If that is more visibility than you intend, Viewer is too broad.

**Do they need to watch an environment's work queue?** Viewer is enough. `environments.get` authorizes the queue at `GET /v1/environments/{environment_id}/work`, a single item at `/work/{work_id}` and statistics at `/work/stats`. The exception is `GET /v1/environments/{environment_id}/work/poll`, which requires `environments.processWork` despite its HTTP method.

**Do they need to see vault credentials?** Through `vaults.get`, Viewer can call `GET /v1/vaults/{vault_id}/credentials` and see which credentials a vault holds. The secret fields of a credential are never returned by the service.

**Do they need to inspect agents?** `agents.list` (`GET /v1/agents`) and `agents.get`, which includes `GET /v1/agents/{agent_id}/versions`, are in Viewer. Creating, updating or archiving an agent uses `agents.create`, `agents.update` or `agents.archive`, so those tasks call for `roles/claude.user` or `roles/claude.admin`.